**Q: I assumed Slack's partnership with Anthropic came down purely to model performance, and safety wasn't really part of the decision. Am I wrong?**

According to Anthropic's customer case study on Slack, safety did play a part. The case study says Anthropic's commitment to safety and compliance solidified the partnership. The reasoning it gives is that Slack's AI solution has to meet the security and data protection needs of all of Slack's customers, especially large enterprises, and it calls those needs paramount. Safety and compliance appears as one of two technical advantages Anthropic lists for Slack's use of Claude, alongside Claude's extensive context window for processing lengthy discussions.